**Any way to pull our current rate limits into a script?**

*I run ops for a team on Claude Models on Google Cloud (Anthropic managed) and want our dashboard to show the limits without someone copying them by hand.*

Yes, the Rate Limits API lets you read your organization's limits from code. To check them by eye, open the Claude Console and go to the Rate limits page at `platform.claude.com/spending/rate-limits`.

One caution if you also plan to record your usage tier: don't take it from the badge on that page. It reads **Custom tier** for all organizations on Claude Models on Google Cloud (Anthropic managed), regardless of the usage tier that each one is actually on.